**Design note: an edit form for Claude API external keys**

Our admin tool needs an edit screen for external keys, the organization's CMEK (customer-managed encryption key) configs. It will call the Claude API's beta Update External Key endpoint, `POST /v1/organizations/external_keys/{external_key_id}`. The request body has three parameters, `display_name`, `geo` and `provider_config`, so the form has three controls. Each parameter is optional and nullable.

**Name.** A text box bound to `display_name`. It stays enabled for every config.

**Geo.** `geo` is the data residency geo, and only `"us"` is supported, so the control offers that one value instead of free text. It is read-only when any workspace references the config, since `geo` cannot be changed from then on.

**Provider.** `provider_config` carries the KMS provider identity and auth coordinates. Its value is one of three shapes, or null:

- `BetaAWSExternalKeyConfig`
- `BetaGCPExternalKeyConfig`
- `BetaAzureExternalKeyConfigParam`

The form shows one panel per provider. For displaying an AWS config, the panel follows the endpoint's example response:

```json
{
  "kms_arn": "arn:aws:kms:us-east-1:111122223333:key/abcd1234-5678-90ab-cdef-000011112222",
  "type": "aws",
  "region": "us-east-1",
  "role_arn": "arn:aws:iam::111122223333:role/anthropic-cmek"
}
```

That gives four rows: `type` set to `"aws"`, the `kms_arn`, the `region` and the IAM role's `role_arn`.

Like `geo`, the provider panel is disabled once a workspace references the config, and its tooltip gives the reason: existing encrypted data needs the config for decryption. In the Google Cloud panel, the provider and `key_name` are never editable.

**Submission.** The client builds the JSON body from the controls that the user changed and leaves the others out, because the endpoint keeps omitted fields unchanged.